**Q: I figured inference tuning and Claude Code would be outside a course about Amazon Bedrock. Am I wrong?**

Both are in scope. Claude Academy's "Claude with Amazon Bedrock" course teaches optimizing inference through three techniques: streaming, temperature control and structured data extraction. It separately teaches using Claude Code, an Anthropic tool that accelerates development workflows, for automated debugging and task execution. Each of these is listed as something you will be able to do once you finish the course. Claude Code is one of the two tools featured in the 7-lesson "Agents" module, alongside Computer Use.